**Modeling `usage.iterations` in my response parser**

*Q: Writing a parser for Claude Messages API responses with compaction turned on. What's inside `iterations`, and should I treat it as optional?*

The `usage.iterations` array holds one entry for each sampling iteration in the request. Every entry has a `type`, for example `"compaction"` or `"message"`, plus `input_tokens` and `output_tokens`:

```json
{ "type": "message", "input_tokens": 23000, "output_tokens": 1000 }
```

With the threshold compaction beta enabled through the `compact-2026-01-12` header, you can expect the array on every response, whether or not the API summarized anything during that request. Its presence therefore tells you nothing about compaction. To learn whether a new summary was written, look for an entry whose `type` is `"compaction"`.